A stargazing app describes tonight's sky as Claude writes, and its developer wants to flag descriptions that were cut short. Reading the very first streamed event never helps, because the value there is always empty.

That is expected when streaming from the Claude Messages API. The `stop_reason` field, which says why generation ended, is `null` in the opening `message_start` event. Its real value is delivered in the `message_delta` event, and no other event type provides it. In Python it is read as `event.delta.stop_reason`:

```python
for event in stream:
    if event.type == "message_delta":
        stop_reason = event.delta.stop_reason
```

Here `stream` comes from `client.messages.stream(...)`. With the value in hand, the app can tell `end_turn`, a natural finish, from `max_tokens`, which means the description hit the request's output limit and deserves a notice that it is incomplete.